**Specification sheet: the research agent Anthropic ran on DeepResearch Bench II**

Anyone building a similar evaluation of Claude models can compare their setup against these entries, which describe Anthropic's measurement of November 3, 2026.

| Item | Setting |
| --- | --- |
| Benchmark | DeepResearch Bench II (Li et al., arXiv:2601.08536, 2026): 132 research tasks, 22 domains, expert-derived binary rubrics |
| Tasks used | 50, drawn from all themes, half English and half Chinese |
| Interface | Messages API with adaptive thinking |
| Repetition | One attempt per task, 3 runs per setting |
| Judge | Claude Opus 4.6 |
| Tools | Search and fetch, hosted by the evaluation harness; no shell |

**Settings.** A setting is one model at one effort level, effort being a Claude Platform control that trades cost for intelligence. There were eight: Claude Sonnet 5.5 at `high`, Claude Opus 5.5 at `medium`, and both Claude Fable 5.1 and Claude Fable 5.2 at `low`, `medium`, and `high`. The three released models had the production safety classifiers on. Claude Fable 5.2 was run before its release.

**Search corpus.** The tools read an Anthropic web index containing nothing dated after March 17, 2026. Each task's source article was filtered out, along with the benchmark's own paper and dataset. Roughly a quarter of fetches came back as errors.

**Charts.** The caching and effort charts in Anthropic's cost-and-intelligence guide come from a different date: October 22, 2026 runs of Claude Fable 5.1, Claude Opus 5.5, and Claude Sonnet 5.5 at those same effort levels. The caching chart re-prices the requests with all input tokens at the uncached rate, and the harness set the cache breakpoints.

**Limits.** The original benchmark uses a different judge, and an Anthropic judge may favor the house style. The resulting scores cannot be compared with the benchmark's leaderboard.